**I'm staring at an empty folder and have no idea where commands, agents and the config file for a Claude Code plugin should go. What in plugin-dev explains that?**

The plugin-structure skill does. Part of Anthropic's plugin-dev toolkit, it is intended for starting a new Claude Code plugin, organizing components or configuring the plugin manifest, the `plugin.json` file. It covers the standard plugin directory structure and auto-discovery, the `plugin.json` manifest format and all of its fields, and how to organize commands, agents, skills and hooks. File naming conventions and `${CLAUDE_PLUGIN_ROOT}` usage are also among its topics.